**When a Claude API key can't use a resource**

A request may name a resource that its API key isn't allowed to use. The Claude API then responds with status 403 and type `permission_error`, and the organization's access and workspace settings in the Claude Console are the things to check. If the 403 shows up in Claude Code or the Claude Agent SDK, consider also whether the conversation being continued came from a different organization, since that can trigger it.